**We're a HIPAA organization. Is there any log entry when a member agrees to move Claude Design projects over to artifacts?**

There is. In the Compliance API activity feed, which you query with `GET /v1/compliance/activities`, look for the type `design_project_statement_accepted`. It records that a member at a HIPAA organization was shown a statement about the move and then chose to move Claude Design projects to claude.ai artifacts. What the member chose is stored in the `action` field, which takes one of two values: "move" or "unspecified". To list only these entries, filter by type:

```
GET /v1/compliance/activities?activity_types[]=design_project_statement_accepted
```